A data engineer named Tobias has Claude Code working on scripts that read files in a folder on his workstation and call an MCP server he set up there. He wants to go to lunch and still answer questions from his phone, without losing access to any of that.

Remote Control fits. With Remote Control, Claude keeps running locally on his workstation the entire time, and the web and mobile interfaces act as a window into that same local session. Because nothing moves, his whole local environment stays available: the filesystem, MCP servers, tools, and project configuration. He runs `/remote-control` in the Claude Code session and follows along from his phone or a browser. His computer has to stay on, and the `claude` process has to keep running.